Ten human-readable questions that an LLM should be able to answer with an MCP server are the end product of a five-step workflow. The author first inspects the target API's documentation (Documentation Inspection), then the server's tools (Tool Inspection), then repeats both to refine their grasp (Developing Understanding), then explores real content without changing it (Read-Only Content Inspection), and finally writes the questions (Task Generation). This sequence is the evaluation process in the MCP Server Evaluation Guide, part of the mcp-builder skill in Anthropic's anthropics/skills repository.